**Q: I've shipped a couple of .mcpb bundles already. Now I want to validate a setting and let users pick several options. Which reference covers that?**

Use the user configuration section of the MCPB Manifest Spec: https://github.com/modelcontextprotocol/mcpb/blob/main/MANIFEST.md#user-configuration. It documents `user_config`, the part of an MCP Bundle's `manifest.json` from which Claude Desktop automatically generates your extension's settings UI.

Both of your needs are covered there, under validation constraints and multi-select patterns. The same place also describes the full `user_config` schema, the available configuration types, and sensitive-data handling.